Captioning a video from a remote URL with QuickDesign requires stating its length through `--duration-seconds <n>`, since the automatic `ffprobe` duration check covers local files. Captioning speech in a language other than English requires `--language` with a 2-letter or 3-letter ISO code such as `es` or `ja`, because the default is `en`. Both options belong to the QuickDesign CLI command `quickdesign video subtitle`.

```bash
quickdesign video subtitle ./final.mp4 --language es -o ./final-subbed.mp4 --wait
```